A staff trainer at a regional library is preparing a workshop on writing better requests to AI models. Participants keep asking practical questions: where should background material go, and when is it time to abandon a long chat?

Claude Academy's AI Capabilities and Limitations course links those questions to the 4D framework, and specifically to Description. Working Memory, the course's name for the fixed context window that an AI model can attend to, is what Description acts on. Knowing how the window works tells a user how to structure context, when to front-load important material, and when to start fresh. The trainer can therefore open the workshop with the window itself: it is fixed in size, the model can't attend to anything outside it, and truncation can be silent. The advice on placing material and restarting conversations follows from those points.